Marek runs a print shop and has two opposing fears about automating his reorder routine. He doesn't want paper ordered without his knowledge, and he doesn't want to click "yes" so often that doing it himself would be quicker.

The `build-agent` skill in Anthropic's Small Business plugin handles both with its guidance on approval gates, the points where a skill pauses for the owner's permission. Every step that sends, spends, publishes or deletes needs a gate, and so does every step where the owner hesitated. Placing an order spends money, so it gets one. The skill also says not to gate everything, because "a skill that asks permission nine times is worse than doing it by hand." Claude is told to gate the consequential and the ambiguous and let the rest run, and to read `reference/skill_authoring.md` for where gates belong and how to phrase them.